"Deploying Claude across your organization: How Anthropic uses Cowork", Anthropic's guide to deploying Claude Cowork, takes its examples from two groups. One group is internal and consists of four of Anthropic's own teams: finance, legal, sales, and product. The other group is external and is made up of customers that are running Claude Cowork in production.